# Budget review: should a recipe app pay for a regional Bedrock endpoint?

A recipe-suggestion app calls Claude through Amazon Bedrock's `bedrock-runtime` endpoint with a `us.`-prefixed model ID that a developer copied from a sample. The review asks whether that prefix is worth keeping.

**What the prefix does.** The front of the model ID selects routing. `global` is the global endpoint, and the remaining prefixes (`us`, `au` for Australia, `jp` for Japan and so on) are regional endpoints, also called CRIS, each named for a geography. The app is therefore on a regional endpoint.

**What it costs.** Regional endpoints are priced 10 percent above global endpoints on Claude 4.5 and later models outside AWS GovCloud. Global endpoints have no premium. As an illustration, usage that would bill $500 on the global endpoint bills $550 on a regional one under those conditions.

**What the premium buys.** A regional endpoint guarantees that data is routed through specific geographic regions, which is why it is required for data residency and compliance requirements. The recipe app has no such requirement. For an application with flexible residency, the global endpoint is the recommended option: it routes each request dynamically to a region with available capacity, for maximum availability and uptime.

**Check before switching.** Endpoint types vary by model, so the team confirms that its model offers `global`. It then sends a test message with the `ant` CLI, setting the `ANTHROPIC_BEDROCK_REGION` environment variable and passing a prefixed model:

```bash
ANTHROPIC_BEDROCK_REGION=us-west-2 ant messages create \
  --model global.anthropic.claude-opus-5-6 \
  --max-tokens 1024 \
  --message '{role: user, content: "Hello, world"}'
```

**Decision.** Replace `us.` with `global.` in the app's configured model ID.